A vice president checking a valuation workbook sees a typed number in a revenue cell and has no idea whether it came from a filing or was someone's estimate. He wants every such number to be traceable. The comps-analysis skill in Anthropic's financial-services repository, which teaches Claude to build comparable company analyses in spreadsheets, has a rule for this in its output checklist.

A hard-coded input cell holds a typed value rather than a formula. The checklist requires every one of them to carry a comment with either (1) the exact data source with citation, or (2) a clear assumption with explanation. It also requires hyperlinks where relevant, such as to SEC EDGAR filings, Bloomberg pages and research reports. In a workbook that passes, the vice president reads the cell's comment to learn whether the figure is sourced or assumed, and follows the link where one applies.